**We enabled context editing on a brief Claude agent run and the cost went up. Bug?**

Probably not, since that result matches what Anthropic measured. Context editing belongs to token hygiene, the practice of trimming unneeded tokens, and token hygiene as a whole counts as a free win on the Claude Platform because it cuts spend without lowering quality. Context editing is a stated exception. It cost more than it saved on the short run that Anthropic measured, and it changed nothing on the long run. Those results are internal and directional, so run your own tasks with and without it and compare cost before counting on a saving.